To stop a disqualified design from passing as merely weak, a trade study can split its options in two. Those satisfying all hard requirements go into a ranked comparison, while every option that failed one goes into a constraint compliance summary stating which requirement it broke. A sample entry reads: "Option D is excluded from the ranking: it exceeds the 400mm envelope constraint at 412mm." Keeping these lists apart throughout is an instruction that the trade-study-report skill of the Claude for Manufacturing plugin gives Claude.